The inventory-planner skill in Anthropic's Small Business plugin treats seasonality as more than the calendar. It tells Claude to ask about and record four kinds of known events: an upcoming big job, contract or event that will draw down stock; a planned promotion or sale; an announced vendor price increase, which sometimes justifies buying early; and a vendor shutdown, around which lead times can double. These become one-time adjustments applied to specific items, always labeled as owner-supplied rather than computed.